Thirty minutes before a renewal call, a customer success manager realizes that her notes on the client are two months old. She needs current usage information, and later that week she also has to look into why another client left. Her company's product data lives in Pendo.

Both jobs match uses named for the Pendo connector. According to its Claude marketplace listing, the connector supports real-time product data integration for tasks like customer call preparation, adoption analysis, churn investigation, and support ticket enrichment. Her renewal call is customer call preparation, and the lost client is churn investigation, churn being the loss of customers. Colleagues studying feature uptake or adding usage context to support tickets fall under the other two examples. The connector is added from claude.com/marketplace/plugins/pendo with the "Add to Claude" link.